**Worked example: finding where the wait goes in a Claude API research assistant**

A team runs a research assistant whose conversations grow over many calls. They have turned on prompt caching and want to know what else could shorten the wait before a response starts.

They begin with evidence. An engineer has read the caching code and believes it is correct, but cache hits are verified from usage, so the team pulls the usage data. Reads appear on most calls, then fall off in some conversations with no cause that anyone can see. This is the case for cache diagnostics, which shows what changed. The team uses it to locate the change, corrects it, and confirms from usage that reads have returned.

Next, someone proposes pre-warming the cache so that the first request after a quiet period is faster. The team asks who sees that request. In this product, a scheduled job makes the first call after each idle stretch, and no user waits on it. Pre-warming belongs only where that first request is visible to a user, so they decline it.

Finally they consider what each call sends. Late in a conversation the requests are large, since the client re-sends the whole history each time. A message thread, controlled by the `thread` field, would let each call after the first carry only its new messages. Their history is long and append-only, so they decide to test a thread, timing whole conversations with caching left on in both the threaded and unthreaded versions.